# Pre-launch checklist: message threads behind a load balancer

Use this list before shipping a service that calls the Claude Messages API from several workers with message threads (beta). A message thread is a conversation the API stores briefly so that continue requests carry only new messages. When the API can't continue one, it answers with a 404 and the error code `thread_not_found`.

- [ ] **One identity per thread.** Every worker that may handle a conversation uses the same API key and workspace. A continue request from another organization, workspace, user or service account than the creator's can't reach the thread. On Claude Platform on AWS, keep the IAM role or user the same as well.
- [ ] **A transcript any worker can read.** The application stores each message, including Claude's replies. Threads are best-effort, and nothing in a response tells you whether the API stored that turn.
- [ ] **Replay is implemented now.** On `thread_not_found`, the worker loads the transcript, sends all of it with `system` and `tools` in a request with `"thread": {"type": "create"}`, and continues from the new response `id`.
- [ ] **Replay has an exit.** When the continue request straight after a replay fails with `thread_not_found` again, the worker sends the conversation without `thread`. The API may be unable to store it; a very large conversation is one such case.
- [ ] **Fresh threads are assumed to fail too.** The error can arrive before expiry. The previous turn may not have been stored, for instance when a fallback model wrote it or when it ended in a tool call cut off by `max_tokens`. New content may also not fit the stored conversation, as with a first image in a conversation that had none.